An incorrect claim in a threat model can keep a later scan from reporting a real vulnerability, so read Claude's draft carefully before you pick **Yes**. Saving the file isn't enough to be certain that it gets used: mention it by name when you request a scan. In Claude Code, the Claude Security plugin's `/claude-security:threat-model` command stores the approved draft as `.claude-security/threat-model.md`.